"Sometimes my question just vanishes," reports a tester of a CAD review assistant built on `claude-opus-5-6`. The logs show a pattern: the lost questions were typed while a stress simulation ran and Claude was busy calling measurement tools.

The assistant uses async tools on the Messages API, where a slow call is answered with `status: "running"` and Claude calls a `wait` tool when it has nothing else to do. For a user message that interrupts a held `wait` call, Anthropic recommends adding reply instructions to the wait answer's `content`. When Claude is calling other tools, there's no wait call to answer, so that text has no place to go, and Claude's reply often doesn't reach the application.

If the message can wait, queue it. Send it once Claude calls only `wait`, placing it last in the message that answers the wait, or once Claude ends its turn.